An agent at a real-estate firm reports something odd about the listing writer: the description saved in the database comes from a different reply than the one that scrolled across her screen. The C# code loops over a stream to display text, then calls `.Aggregate()` to fetch a copy for storage.

In the Claude API C# SDK, each pass over a stream sends a new request. The display loop and the `.Aggregate()` call were therefore two separate requests. The rule is to pick one approach per stream: `.Aggregate()` when only the final `Message` is wanted, or `.CollectAsync(aggregator)` when events are handled as well. The listing writer needs the second:

```csharp
var aggregator = new MessageContentAggregator();
await foreach (RawMessageStreamEvent streamEvent in client.Messages.CreateStreaming(parameters).CollectAsync(aggregator))
{
    // show text to the agent here
}
Message message = aggregator.Message();
```

The displayed text and the stored `message` now come from one request.